The earnings-analysis skill in Anthropic's earnings-reviewer plugin (anthropics/financial-services) marks hyperlinks as CRITICAL in its best-practices guide. All URLs in the Word report must be clickable hyperlinks with meaningful display text, formatted blue and underlined, and tested; no raw URLs may appear. SEC filings link to the EDGAR viewer. The report ends with a "Sources & References" section that lists all earnings materials with dates, prior period references and consensus data sources, the last included even when subscription data has no link.